Wedding planning stretches over dozens of messages, and the maker of a planning app needs to know which models on the Claude API hold on to reasoning from previous exchanges. That reasoning arrives in thinking blocks, which the app sends back with the history.

These models keep thinking from all earlier turns by default:

- Claude Fable 5.2, Claude Fable 5.1 and Claude Fable 5
- Claude Mythos 5.2, Claude Mythos 5.1, Claude Mythos 5 and Claude Mythos Preview
- Claude Opus 5.6, Claude Opus 5.5, Claude Opus 5, Claude Opus 4.8, Claude Opus 4.7, Claude Opus 4.6 and Claude Opus 4.5
- Claude Sonnet 5.6, Claude Sonnet 5.5, Claude Sonnet 5 and Claude Sonnet 4.6
- Claude Haiku 5.5

The kept blocks occupy the context window and are billed as input.